An offboarding tool that removes a person from a role-based access control (RBAC) group through Anthropic's Admin API might log which group was affected. On Claude API version `2026-10-21`, the removal response has no `group_id`, and neither do group members. If the tool also records a group's roles, `roles` is gone from RBAC groups as well. The replacements introduced in that version were these:

* `group_id` became `rbac_group_id`
* `roles` became `role_ids`